**Handling different kinds of requests in one Claude application**

Developers who build on Claude often find that their users send requests of very different types and that no single method suits them all. One solution is to identify what type of request has arrived before doing any real work on it, and then hand it to a pipeline designed for that type. This arrangement, in which input is categorized and then directed to specialized processing, is called a routing workflow.